**Getting a 400 with `task_budget` total set to 10000. Why?**

The value is under the minimum. Task budgets, the beta Claude Messages API feature that gives Claude an advisory token allowance for an agentic loop, accept a `task_budget.total` of 20,000 tokens or more. Anything smaller returns a 400 error. Switching models won't help, because the floor is the same on every supported model. The smallest valid setting, in Python:

```python
output_config = {
    "task_budget": {"type": "tokens", "total": 20000},
}
```

Passing validation doesn't mean the budget suits the job. For a multihour agentic coding task, 20,000 tokens is clearly too little, so size the value from your measured per-task token usage.